Consider a streamed Claude API request that combines the server tool `web_search` with a developer's own `write_file` tool. Only `write_file` can opt out of input buffering, since server tools such as `web_search`, `code_execution` and `mcp_toolset` do not have a valid field for it. If the same request were sent without streaming, the option should be omitted from `write_file` too, because it would be ignored. The field in question is `eager_input_streaming`.